The package `github.com/anthropics/anthropic-sdk-go/v2/packages/param` provides `param.SetJSON`, which attaches raw JSON to request parameters and needs Anthropic Go SDK v1.20.0 or later. When the task is rebuilding parameters from stored JSON, choose it over `param.Override[T](any)`, the more general function for sending a custom value. `param.SetJSON` has two advantages here: there is no type parameter to spell out, and the round-trip intent is explicit.

```go
import "github.com/anthropics/anthropic-sdk-go/v2/packages/param"

param.SetJSON(b, &params) // b is the stored JSON
```